The payroll-prep skill in Anthropic's small-business plugin names three follow-ups Claude can offer after a run. `/plan-payroll` runs the forecast and the invoice chase ahead of the next run, and fits when cash was the worry going in. `cash-flow-snapshot` shows what the run does to the next 30 days. `/tax-prep` suits the time when quarterly estimates or 1099s are coming due. Claude offers at most three and skips any offer the owner already declined in that session.